A school's IT technician is writing a print-request tool on the Model Context Protocol (MCP). Teachers almost always need 30 copies, yet they type the figure every time. He wants a whole-number field between 1 and 200 that starts at 30.

Elicitation, the MCP feature for requesting information from a user on demand, describes numeric fields with `NumberSchema`. Under SEP-1034 (created 2025-07-22, Final), its `type` is `"number"` or `"integer"`. The fields `title`, `description`, `minimum` and `maximum` are optional, and the proposal added an optional `default?: number`. His property inside `requestedSchema` looks like this in TypeScript:

```typescript
copies: {
  type: "integer",
  title: "Copies",
  minimum: 1,
  maximum: 200,
  default: 30
}
```

The default is written as a number because it must match the schema type. SEP-1034 omits later protocol changes, so the current MCP specification remains authoritative.